**Test plan: a command-line tool that prints thinking summaries**

*Code under test.* A Python SDK function streams a Claude API response from Claude Sonnet 5.6's sibling, Claude Opus 5.6, printing the summary of Claude's thinking and then the answer.

```python
import anthropic

client = anthropic.Anthropic()

def ask(prompt):
    with client.messages.stream(
        model="claude-opus-5-6",
        max_tokens=16000,
        thinking={"type": "adaptive", "display": "summarized"},
        messages=[{"role": "user", "content": prompt}],
    ) as stream:
        for event in stream:
            match event.type:
                case "content_block_start":
                    print(f"\n[{event.content_block.type}]")
                case "content_block_delta":
                    delta = event.delta
                    match delta.type:
                        case "thinking_delta":
                            print(delta.thinking, end="", flush=True)
                        case "text_delta":
                            print(delta.text, end="", flush=True)
```

*Case 1: thinking and answer.* Expect a `[thinking]` label with summary text beneath it, then a `[text]` label with the answer. Fragments should join without added line breaks, because each `print` of a delta passes `end=""` and `flush=True`.

*Case 2: no thinking.* Output that opens with `[text]` passes. The thinking block is optional, so no test may require one.

*Case 3: delayed summary.* On Claude Opus 5.6, and equally on Claude Sonnet 5.6, the summary is not delivered until the reasoning is over. A quiet period before it prints is correct behavior. If the tool must show status in that period, the feature to add is thinking titles.

*Case 4: uneven delivery.* Thinking text may land as large chunks with gaps between them. Tests should not assert a small chunk size or treat a gap as a failure.